**Dropping the regular expression that fishes data out of prose**

Kwame extracts invoice fields with the Claude API by asking for JSON and then trimming away surrounding chatter with a fragile pattern match. Tool use, where a request describes tools that Claude can call, offers another route to JSON output. A reference answer in the evaluation set of the July 2024 Claude Cookbook guide "Retrieval augmented generation", from the Claude 3 era, stresses three things:

1. Provide a single tool.
2. Set `tool_choice` explicitly.
3. Write the tool's name and description from the model's perspective.

Kwame would define one tool for recording invoice details, set `tool_choice` himself, and word the description as Claude would read it. Schema definition, error handling and testing may be useful too, but they do not replace these points. The guide's judge, Claude 3.5 Sonnet, failed an answer that covered only those topics.